**Look at what live traffic already returns**

Before running any new test of whether edited history is rejected, inspect responses that the application has received from a Claude model with preserved thinking, like Claude Fable 5.1. Some requests may have come back as 400s from the check on replayed `thinking` blocks. Batch status codes will not help, because the Message Batches API gives 200 whichever way the check went. For error-free requests that carried the beta header `thinking-binding-controls-2026-08-01` alone, each failed block shows up as its own `thinking_mismatch_allowed` entry.